**Q: Two models are a few points apart in Anthropic's Terminal-Bench 3 results on Claude Managed Agents. How much should I read into that?**

Be cautious, since single runs swing by 5 to 11 points. The measurements, from August 27 to 28, 2026, ran the 74 tasks of Terminal-Bench version 3.0, a public terminal-agent benchmark, twice per model at `high` effort. Scores are raw pass rates over 148 attempts. Two custom tools, a shell and a file editor, replaced the built-in tools of Claude Managed Agents.

Don't line these scores up with outside numbers either. They are not comparable with the public Terminal-Bench leaderboard, or with the Terminal-Bench 4.0 results in the Claude Opus 5.5 system card, which come from runs in Claude Code at `max` effort.